One change in the move from Claude Opus 5.5 to Claude Fable 5.2 raises no error at all. Requests that relied on the default thinking depth go up a level, from `medium` on the old model to `high` on the new one, and the only signs are different cost, latency and results. To control this, test the levels again in an effort sweep against your own evals, record fresh cost and latency figures, and stop depending on the default by setting `effort` explicitly.